# How to turn a Claude Console usage export into a replacement list

An inherited codebase often names Claude models in more places than anyone remembers. A usage audit shows which keys call which models, and Anthropic's recommended replacements give the target for each old ID.

1. Open the Usage page in Claude Console and click **Export**.
2. Read the downloaded CSV, which breaks usage down by API key and model.
3. Search your repositories and configuration as well, then sort every old model ID into one of the groups below.

**Move to `claude-opus-4-8`:**
- `claude-opus-4-1-20250805` (retired August 5, 2026)
- `claude-opus-4-20250514` (retired June 15, 2026)
- `claude-3-opus-20240229` (retired January 5, 2026)
- `claude-2.0` and `claude-2.1` (retired July 21, 2025)

**Move to `claude-sonnet-5-5`:**
- `claude-sonnet-4-20250514` (retired June 15, 2026)
- `claude-3-7-sonnet-20250219` (retired February 19, 2026)
- `claude-3-5-sonnet-20240620` and `claude-3-5-sonnet-20241022` (retired October 28, 2025)
- `claude-3-sonnet-20240229` (retired July 21, 2025)

**Move to `claude-sonnet-5-6`:**
- `claude-sonnet-4-5-20250929`. The September 30, 2026 notice for Claude Sonnet 4.5 named this newer target, so a blanket rule that sends every Sonnet ID to `claude-sonnet-5-5` misses Anthropic's recommendation.

**Move to `claude-haiku-4-5-20251001`:**
- `claude-3-haiku-20240307` (Claude Haiku 3, retired April 20, 2026)
- `claude-3-5-haiku-20241022` (Claude Haiku 3.5, retired February 19, 2026)

A retired model is no longer available, and requests to it fail. The dates above hold for Anthropic-operated platforms, including the Claude API. Amazon Bedrock and Claude Models on Google Cloud (Google managed) are partner-operated and keep their own schedules. Test each application against its new model, then update the code.